**Q: Did Anthropic work on the Agent Skills standard alone?**

By its own account, no. In "The Complete Guide to Building Skills for Claude," Anthropic wrote, "We've been collaborating with members of the ecosystem on the standard, and we're excited by early adoption." Agent Skills is the format that Anthropic published as an open standard, on the belief that skills should be portable across tools and platforms in the way MCP is. The statement describes the situation when the guide was written: collaboration was under way, and Anthropic characterized adoption as early.